**I'm running the anthropic-sdk-java tests over and over while I chase a bug, and the mock server comes up and goes down every single time. Can I just leave one running?**

You can. By default `./scripts/test` starts a mock server, generated from the OpenAPI spec, and shuts it down when it finishes. To keep one alive across several test runs, start it yourself first, in either of two ways:

```sh
$ ./scripts/mock --daemon   # background, on 127.0.0.1:4010
$ ./scripts/mock            # or in the foreground
```

The `--daemon` form puts the server in the background on 127.0.0.1:4010, and the plain form keeps it in the foreground. When you then run `./scripts/test`, it detects the server that is already up and reuses it.